**Q: Where does the TRES counterparty export get saved, and what is the file called?**

The `tres-export-3rd-party-contacts` skill in the TRES Finance plugin for Claude Code tells Claude to save the XLSX workbook of unidentified addresses to the outputs directory. It asks for a descriptive filename along these lines:

```
tres_3rd_party_contacts_<org_name>_<date>.xlsx
```

Spaces and special characters are to be replaced with underscores, so an organization name made of two words would appear with an underscore between them. The pattern is offered as an example of a descriptive name that combines the organization name and the date.